Manual processes cannot spot potential misuse, emerging risks, and unintended outcomes at the scale that increasingly powerful and autonomous AI demands, KPMG's Todd Lohr argued in his November 2026 interview with Anthropic. What helps fill that gap, in his view, is an extra oversight layer that continuously evaluates how AI systems are used and raises signs of serious misuse for KPMG staff to review. That layer is the automated misuse review in Anthropic's Enterprise Frontier Safeguards.